**I juggle a direct Anthropic organization and a Claude Platform on AWS one, and I keep losing track. How can I tell which one the Claude Console is showing?**

Look at the bottom-left of the Claude Console sidebar. When you've signed in by way of the AWS Console, an indicator there reads **Account managed by AWS**.

That sign-in route also sets the scope: the Claude Console shows your Claude Platform on AWS organization, which is separate from your direct one. To get there, start on the **Claude Platform on AWS** service page in the AWS Console, click **Sign in**, and confirm the indicator before changing settings.